`/ramp --card` generates the student reference card in the legal-clinic plugin of Anthropic's claude-for-legal repository. The card is printable, one page long, and meant to be handed out on day one. It has four parts: a condensed table of the plugin's commands, what Claude can and can't help with, the verification habits from Part 4 of the `/ramp` onboarding walkthrough, and who to ask when stuck, using the professor's name from the clinic's CLAUDE.md configuration file.

```
/legal-clinic:ramp --card
```